Ownership and lifetimes for a move to Rust, nullability for TypeScript strict, interface contracts, error propagation: each is something a target language can demand that developers previously carried only in their heads. Anthropic's Claude Code Migration Kit calls such a demand a gap, and its gap inventory prompt takes it through the `[name your gap]` placeholder. The same prompt also needs a model for its reviewers. That choice comes from the Model plan approved at the feasibility gate and goes into `[reviewer model]`.